**I figured Managed Agents was limited to Opus and Sonnet. Any chance Haiku works, or Fable and Mythos?**

All three families have supported models, so Claude Managed Agents (beta) is broader than you assumed.

Haiku has two entries: `claude-haiku-5-5` and `claude-haiku-4-5-20251001`.

Fable has three: `claude-fable-5-2`, `claude-fable-5-1`, and `claude-fable-5`.

Mythos has four: `claude-mythos-5-2`, `claude-mythos-5-1`, `claude-mythos-5`, and `claude-mythos-preview`.

Use the IDs as written. The Haiku 4.5 ID includes its date, `20251001`, while `claude-haiku-5-5` has no date suffix. Fable and Mythos share the same version pattern of `5-2`, `5-1`, and `5`, but only Mythos has a preview model among those supported.